# How a Claude API Price Is Built

Anthropic lists Claude API model prices in US dollars per million tokens. The unit is abbreviated MTok, so a rate of $5 / MTok means five dollars for each million tokens. Every Claude model carries five such rates:

1. **Base input tokens.**
2. **5m cache writes**, charged when a prompt prefix is written to the 5-minute prompt cache.
3. **1h cache writes**, charged when a prompt prefix is written to the 1-hour prompt cache.
4. **Cache hits and refreshes**, charged when a prefix is read back from the prompt cache. The read also refreshes the cached prefix.
5. **Output tokens.**

Claude Opus 5.6 and Claude Opus 5.5, which share identical prices, show the five rates together. Base input is $4 / MTok, a 5-minute cache write is $5 / MTok, a 1-hour cache write is $8 / MTok, a cache hit is $0.20 / MTok, and output is $20 / MTok. Both models cost less than Claude Opus 5.

The cache hit rate is a multiple of the base input price, and that multiple depends on the model:

| Multiplier | Models |
| :-- | :-- |
| 0.025x | Claude Fable 5.2, Mythos 5.2, Fable 5.1, Mythos 5.1 |
| 0.05x | Claude Opus 5.6, Opus 5.5, Sonnet 5.6, Sonnet 5.5 |
| 0.1x (standard) | All other Claude models |

For Claude Opus 5.6 the arithmetic is $4 × 0.05 = $0.20 per million tokens read. Applying the standard 0.1x figure to that model would give $0.40, twice the real rate.